**How do I find unsuccessful attempts to get at a file in one of our Claude projects?**

Query the Compliance API activity feed for `claude_project_file_access_failed` (object name `ClaudeProjectFileAccessFailed`), which records that an attempt to access a file in a Claude project failed.

```
GET /v1/compliance/activities?activity_types[]=claude_project_file_access_failed
```

Both identifying fields are required. `claude_file_id` is the tagged ID of the file the request tried to access, in a form like "claude_file_01HX...", and `claude_project_id` identifies the project. Results are paginated, and a page can hold fewer than `limit` activities while `has_more` is `true`, so keep paging until `has_more` is `false` before you count the failures.